**Q: WhoId versus WhatId on a Salesforce Task: which one points to the person?**

`WhoId` does. According to the Salesforce REST API reference in the `salesforce-api` skill of `anthropics/claude-tag-plugins`, `WhoId` on a `Task` refers to a Lead or a Contact, and `WhatId` refers to any object. The remaining common `Task` fields are `Subject`, `Status`, `Priority`, `ActivityDate`, `OwnerId` and `Description`. The `Event` sObject (record type) carries `WhoId`, `WhatId` and `OwnerId` as well, and its common list adds `Subject`, `StartDateTime`, `EndDateTime` and `Location`. One difference to note between the two lists is timing: `Task` has the single `ActivityDate`, whereas `Event` has a start and an end.